**Q: We run ADFS, not Entra. Will our people be able to use their agency logins with Claude for Government, and what does setup involve?**

Yes. Members of a Claude for Government tenant sign in through their agency's identity provider, and ADFS, Microsoft Entra and Okta are all examples of providers you can use. The requirement is that the provider supports either SAML 2.0 or OpenID Connect (OIDC).

Setup has two halves. First, register Claude for Government as an application inside your identity provider. Second, enter the provider's connection details on the Identity and access page. Before you connect, you need a verified domain and a tenant administrator whose email address is at a verified domain.